An IT lead at a mid-sized firm is asked whether an AI assistant could work with the software that sales, legal and finance staff already open every day. She wants to see named applications.

The sample tasks on Anthropic's Claude product overview page give her a list. They are shown running on "Opus High," and each step names the tool it uses. Scheduling and messages go through Google Calendar, Slack and Gmail. Files come from Google Drive, and documents are produced in Microsoft Word, Microsoft Excel and Microsoft PowerPoint. Marketing numbers come from Amplitude and Google BigQuery. Sales examples use Salesforce and Gong, and legal examples use CourtListener and Everlaw.

These are the tools that appear in the demos. For her firm's other software, the page directs readers to browse connectors for the tools they already use.